The "file does not exist" error covers two situations for the `str_replace` and `insert` commands of the Claude API memory tool: the file is missing, or the path points to a directory. Your handler, the application code that executes Claude's memory requests, treats both the same way. The recommended text differs by command:

- `str_replace`: `Error: The path {path} does not exist. Please provide a valid path.`
- `insert`: `Error: The path {path} does not exist`

Only the `str_replace` version ends with the request for a valid path.